**What are investment analysts actually doing with Claude for Excel?**

One customer quoted on Anthropic's Claude for financial services page gave a concrete list. Its investment professionals, it said, "live in data and analytical models, and Claude for Excel meets them there." According to that customer, analysts use Claude for Excel for three things: building and updating coverage models, separating signal from noise, and pressure-testing their work. The customer characterized the result as "a step-change in efficiency." That description of the gain is the customer's own wording about its analysts' experience.